**Should my end-of-round update paste the whole markdown table, or just link to the report?**

That depends on which report your Claude eval hill-climb produces. With the full viewer, follow the one-line headline with a pointer to `report.html#tab=summary`. Its Summary tab is the status table (one row per round, with scores, performance and cost) in sortable form, and the diff drawer that shows a round's change is one click away. The lite report is different because it shows only the primary metric. In that case, paste the markdown table under the headline, since it is what carries the guardrail, perf, `$/run` and `spend` columns that the lite report leaves out.